**If I add Claude to a private Slack channel and pick "Only channels Claude is in," will search cover it? And does search work in guest channels?**

No to both. Claude Tag's **Channels Claude can search** setting has two values, **All public channels** and **Only channels Claude is in**, and neither one brings private channels into workspace search. The second value means public channels Claude has been added to.

In a channel that includes a Slack guest, workspace search is unavailable no matter which value applies, even when the guest setting is **Full access**. Search results could contain content the guests can't see in Slack. To have Claude search the workspace, ask from a channel without guests.